**Is the certificate ID enough to fetch a tunnel certificate, or do I need the tunnel too?**

I'm maintaining an older integration on the Admin API's MCP tunnel endpoints and only stored the certificate IDs.

**Answer:** You need both values. The Claude Admin API's Get Tunnel Certificate endpoint has two path parameters, each a string:

- `tunnel_id` is the ID of the Tunnel.
- `certificate_id` is the ID of the Tunnel Certificate.

They fill in the route `GET /v1/organizations/tunnels/{tunnel_id}/certificates/{certificate_id}`. Keep in mind that this endpoint is deprecated. It works for existing integrations during a migration window and will then be removed, with `/v1/tunnels` on the Claude API as its successor.